One endpoint is named in the data handling terms for Claude's faster output option: `/v1/messages`, the Messages API endpoint, with `speed: "fast"` in the request. Calls of that form are eligible for HIPAA readiness. They are also eligible for zero data retention, where restrictions apply to Covered Models. The option those calls use is fast mode, which is offered on select Claude models and increases output tokens per second by up to 2.5x.